**Making the 1M-context variant preselected in the Claude Desktop model picker**

*In our managed Claude Desktop setup, can I have the model picker start on the 1M-context variant of our default model?*

You can, with `inferenceModels[].prefer1m`. The brackets mean that `prefer1m` is a subfield set on an individual entry of the `inferenceModels` list. It is a boolean, and it first shipped in Claude Desktop v1.21459.0 on 2026-07-14. Setting it makes the 1M-context variant of that model the default selection in the picker.

One condition applies: the subfield takes this effect when the model it is set on is the default entry. Put `prefer1m` on the `inferenceModels` entry that serves as your default, and make sure devices have v1.21459.0 or a later version.